The QuickDesign CLI skill, part of the `quickdesign` plugin in Anthropic's claude-plugins-community GitHub repository, contains a decision tree that tells Claude which document to open first for each type of job. UGC (user-generated content), talking-avatar, promo, explainer and multi-segment ad requests begin at `pipelines/ugc-video.md` and continue to `models/seedance-2.0-r2v.md`. Image edits, meaning angle changes, state changes and multi-product compositions, begin at `models/nano-banana-2.md` and continue to `references/multi-reference-pattern.md`.